# How to set up a bank reconciliation in Claude Cowork

These steps start a reconciliation in Cowork, a workspace in Claude, using the Claude Desktop app.

1. **Install and open.** Download Claude Desktop and start a Cowork session.
2. **Share your files.** In the chat bar, select **Work in a folder** and choose the folder that holds your financial files. To supply individual files, use the **+** button.
3. **Decide where results go.** Before the task begins, point Cowork to the folder where you want the final journal entries saved. With access to that folder, Claude can write the reconciliation output straight into it.
4. **Ask for the output you need.** Claude reads your bank statements and chart of accounts (your list of accounts) and checks each transaction against those documents. Spend your prompt on the deliverable: a reconciliation report, journal entries that correct the discrepancies, or both. For example:

   > Can you analyze the transactions, match them to the right accounts, and flag anything that doesn't line up? If there are discrepancies, I'd love journal entries to fix them.

5. **Answer questions and read the plan.** Claude may follow your first prompt with clarifying questions about your accounts, then build a plan that you can review in the sidebar. This step helps it reconcile more thoroughly and return a more complete result.
6. **Follow progress in the sidebar.** The **Context** panel lists the source files Claude is referencing, such as your statement export. The **Outputs** panel displays the files Claude creates as they are generated, such as a journal entries spreadsheet.